**Q: My habit is to activate the Python venv in my project folder and then launch Claude Code. Lately I've been trying `/ship`, and no watch ever starts on my pull request. Could the venv really matter?**

Yes. A watch, Claude's ongoing work on your pull request, doesn't start when your `PATH` holds a folder inside the checkout. Activating a Python virtual environment that's in the checkout causes this, and so does starting `claude` through `npx` or a package script.

Start a session without that folder. In your shell, run:

```
deactivate
claude
```

You need `deactivate` only if you use a virtual environment. In every case, start `claude` directly. Then type `/steward`, or `/ship` if the message says to run it again or your GitHub branch has no pull request.